# How to give a Claude Code subagent its own MCP servers

Suppose you want browser testing through Playwright, but you don't want Playwright's tool descriptions taking up context in your main Claude Code conversation. Put the server in a subagent's `mcpServers` frontmatter field, which gives that subagent access to MCP servers the main conversation doesn't have.

1. Create the agent file with both kinds of list entry:

```yaml
---
name: browser-tester
description: Tests features in a real browser using Playwright
mcpServers:
  # Inline definition: scoped to this subagent only
  - playwright:
      type: stdio
      command: npx
      args: ["-y", "@playwright/mcp@latest"]
  # Reference by name: reuses an already-configured server
  - github
---

Use the Playwright tools to navigate, screenshot, and interact with pages.
```

2. Write the inline entry as you would a `.mcp.json` server entry. The schema is the same, the server name is the key, and the supported types are `stdio`, `http`, `sse`, and `ws`.

3. Leave Playwright out of `.mcp.json`. Defining it inline here instead is what keeps it out of the main conversation entirely.

4. Use a plain string only for a server that is already configured in your session, as `github` is here.

The two entries have different lifetimes. Claude Code connects the inline `playwright` server when the subagent starts, provided the trust rule for the agent file's folder is met, and disconnects it when the last agent using it finishes. The `github` reference shares the parent session's connection.

If the file lives in your project's `.claude/agents/`, trust that folder first, or Claude Code v2.1.238 and later will skip the inline server.